**Is Refresh on a linked account in Anthropic's Verification Portal just a harmless status reload?**

No, it does something you can't reverse on your own. A linked cloud account is one you've proved you administer. A refresh verifies the account again and links its new Claude Platform organization to your organization.

It exists for cases where you set up Claude Models on Google Cloud (Anthropic managed) or Claude Platform on AWS after the account was already linked. You can't undo the resulting link yourself. Before clicking, check for reasons to wait, the same check you make before linking an account. For example, contact your Anthropic account team first if the account already has zero data retention (ZDR) or a data retention exemption.